# Six Best Practices for Claude Code Action

Claude Code Action (`anthropics/claude-code-action`) is a general-purpose GitHub Action that brings Claude Code to pull requests and issues, where it can answer questions and implement code changes. The project's FAQ, kept at `docs/faq.md`, closes its guidance with six best practices. Users are advised to specify permissions explicitly, use GitHub Secrets for API keys, be specific with tool permissions, test in a separate branch, monitor Claude's token usage, and review Claude's changes before merging.

Two of these concern how the workflow file is written. The first is to "always specify permissions explicitly" in that file. A GitHub Actions workflow declares what it may do in a `permissions` block, and the action depends on what appears there. With the default GitHub App authentication, for instance, the workflow must include `id-token: write`, because the Claude GitHub app needs an OIDC token in order to function; leaving it out leads to OIDC authentication errors.

The second concerns credentials. API keys belong in GitHub Secrets, and the FAQ says never to hardcode them. Its own examples follow this rule by passing the key as a secret reference:

```yaml
anthropic_api_key: ${{ secrets.ANTHROPIC_API_KEY }}
```

A different kind of practice applies once the action is running. The FAQ asks teams to monitor Claude's token usage, and it gives the reason directly: watching consumption helps avoid hitting API limits. Permissions and secrets are settled when the workflow is written, while token usage is something to keep checking as the action is used.